**Our reps spend most of the day on the phone, and I'm new to these plugins. Does the Allo plugin for Claude have anything for calls and dialing, or is it mostly texting?**

Calls are covered along with SMS. The Allo listing on the Claude marketplace says users can pull call transcripts and recordings directly from Claude, and its tool list includes four names about calls and dialing:

```
allo_add_call_tags
allo_add_to_dialing_queue
allo_get_dialing_queue
allo_get_call_flow
```

Two of them concern the dialing queue: `allo_add_to_dialing_queue` and `allo_get_dialing_queue`, an add tool and a get tool. Call tags appear in `allo_add_call_tags`, and the call flow appears in `allo_get_call_flow`. The listing describes Allo as an AI-powered sales communication connector, and it also covers managing CRM (customer relationship management) contacts and deals.